An organization that provisions Claude Code access through Google Vertex AI or Amazon Bedrock has its terminal users follow a three-part sequence: export a variable with the value `1`, set up the matching cloud credentials, and run `claude`. GCP credentials go with Vertex AI, and AWS credentials go with Bedrock. For Vertex AI, the export line is `export CLAUDE_CODE_USE_VERTEX=1`; the Bedrock equivalent is `export CLAUDE_CODE_USE_BEDROCK=1`.